**Code review: detecting a Claude Fable 5 classifier block in Python**

The submitted code inspects the parsed JSON body of a Messages API response from `claude-fable-5`, called with no `fallbacks` configured:

```python
def retry_target(status, body):
    if status != 200 or body["stop_details"]["category"] == "cyber":
        return body["stop_details"]["recommended_model"]
    return None
```

**The status test misses blocks.** A classifier block is the API's answer to a request that appears to violate Anthropic's safeguards, and it arrives as HTTP 200. Its marks are `stop_reason: "refusal"` and a `stop_details` object holding `type: "refusal"`, a `category` and an `explanation`.

**The branch is on the wrong field.** Test `stop_reason`, and leave `content` and `stop_details` out of the decision. `stop_details` is informational and may be null, in which case this code crashes. Treat a null value as a generic refusal tied to no category.

**`recommended_model` won't be there.** The API fills `stop_details.recommended_model` only when fallbacks were configured and the fallback couldn't execute. This request has no fallbacks, so a plain block omits the field and the lookup fails.

**Not every refusal is a classifier block.** Fable 5 can also decline on its own for other policy reasons, which is a model refusal. Both kinds surface as `stop_reason: "refusal"`. Keep `stop_details.category` for logging, since it tells which classifier blocked the request.

Suggested replacement:

```python
def describe_refusal(body):
    if body.get("stop_reason") != "refusal":
        return None
    details = body.get("stop_details")
    if details is None:
        return "generic refusal"
    return details.get("category") or "refusal, no category given"
```

The caller can then retry on `claude-opus-4-8`, the model that Fable 5 customers are advised to fall back to.